# What the Guideline-Generation Skill Builds

Brand Voice is a partner-built plugin from Tribe AI for Claude Cowork, kept in the anthropics/knowledge-work-plugins repository on GitHub. One of its skills, guideline-generation, takes raw brand materials and produces brand voice guidelines that are LLM-ready. The result is meant to be structured and enforceable, and it carries two further elements: confidence scores and open questions.

The skill tells Claude to merge everything it has learned into one guideline document, following the template in `references/guideline-template.md`. Three key parts of that document are the "We Are / We Are Not" table, Voice Constants vs. Tone Flexes, and the Tone-by-Context Matrix.

The skill calls the "We Are / We Are Not" table the core brand identity anchor. Each row sets an attribute beside its counter, as in these two examples:

| We Are | We Are Not |
|---|---|
| Confident | Arrogant |
| Approachable | Casual or sloppy |

Claude is to take the attributes from whichever patterns recur most consistently across the materials, and each row should have evidence behind it.

Voice Constants vs. Tone Flexes states what stays fixed and what adapts. Voice consists of personality, values and the "We Are / We Are Not" pairs, and it holds constant in all content. Tone consists of formality, energy and technical depth, and it flexes with context. The table therefore belongs to voice: a brand whose table lists "Confident" keeps that attribute in every piece, while the formality of the writing may rise or fall.